**Q: Which Claude subscriptions actually bundle API credits? I keep hearing different lists from coworkers.**

Three plans include monthly credits for the Claude API: Claude Max, Claude Ultra, and Claude Team. If you hold one of them, you claim the included credits in order to use them, and that claim is one of the ways to get started on the Claude API. Anyone outside those three plans should expect to begin with no credits, because new Claude API accounts don't include free ones and there is no free tier. In that case, credits are bought on the Billing page of the Claude Console, `platform.claude.com/spending/billing`, with a minimum purchase of $5 USD.